**Why no next prompt was offered after a Claude Code turn**

An empty input box after Claude's reply doesn't mean the suggestion feature is disabled. Being in plan mode, or having just received a response that ended in an error, is enough for Claude Code to offer nothing that time. A cold prompt cache has the same effect, because Claude Code avoids the unnecessary cost, and some sessions get none after a conversation's first turn. In an agent team, the lead sees proposals while teammates' sessions by default do not. These are among the individual skips that apply to prompt suggestions.